**Holding back a new model release in Claude Code**

A newer model such as Opus 5.5 can become selectable without any change to an organization's allowlist. Once Claude Code supports the release, an existing `claude-opus-5` entry in `availableModels` covers it, because the newer ID extends that entry. An admin who prefers to keep the release out can turn to `deniedModels`, which lists models to block, or `availableModelsMatch`, which can limit each ID to its named version. These are managed settings and need v2.1.283 or newer.